A community-radio network writes show blurbs with Claude Platform on AWS. Its systems administrator builds a weekly activity digest from AWS logs and finds that some of a producer's clicks in the Claude Console never show up, although API traffic does.

The boundary is the AWS gateway. AWS CloudTrail, which the customer configures in its own AWS account, can capture all requests that go through that gateway. It cannot capture Claude Console requests that reach Anthropic directly, so the digest should be labeled as covering gateway traffic only. Gateway operations classed as Data events, such as inference, also need explicit data event logging configuration, at additional CloudTrail cost.

Enabling the logs does not widen who sees the blurbs. Neither AWS nor Anthropic gains access to customer content beyond what is necessary for billing and service operation.